Intuit collaborated extensively with Anthropic's team to further optimize Claude's performance for TurboTax. Nhung Ho, Intuit's Vice President of AI, described the arrangement this way: "Anthropic provides exceptional support, giving us direct access to expert researchers who help us get the most out of Claude." Ho added, "Our close partnership has been instrumental in pushing output quality for our customers."